"User profile" means, in Claude Platform OAuth (beta), a record standing for one of your customers. The record lives in your own Claude organization, which is your company's organization account with Anthropic. It is one end of a customer's connection: that connection ties the customer's Claude organization to the user profile. A connection is the record of a link to your app.